**Q: My hooks save environment variables via `CLAUDE_ENV_FILE`. Do those reach commands when Claude Code uses PowerShell?**

They can, starting with Claude Code v2.1.296. Commands run in the PowerShell tool, which lets Claude execute PowerShell natively, receive the variables that hooks persist through `CLAUDE_ENV_FILE`.

Two caveats apply. The behavior requires Claude Code v2.1.296 or later, so check your version first if a value is missing from a PowerShell command. It is also subject to certain conditions, so don't assume that every variable a hook persists will arrive in every case. Confirm that a value shows up in a PowerShell command before you depend on it.